**Grouping Claude Code plugins by provenance**

When an administrator wants to break down a fleet's active Claude Code plugins by where they come from, the OpenTelemetry data already sorts each one into a category: `"official"`, `"community"`, `"org"`, `"user-local"` or `"default-bundle"`. Claude Code attaches that category to the event it logs for every enabled plugin as a session starts. The attribute to group by is `plugin.scope`, and the event is `claude_code.plugin_loaded`.